**Q: A person on our team approves each action Claude proposes, one screen per action. Can I stop it from batching several calls together?**

Yes. What you're seeing is parallel tool use: by default, a Claude Messages API response might hold several `tool_use` blocks, one for each tool call. Switch it off with `disable_parallel_tool_use`, which lives inside the `tool_choice` object:

```json
{
  "tool_choice": { "type": "auto", "disable_parallel_tool_use": true }
}
```

Paired with the `auto` type, this caps each response at one tool call. The limit is "at most one", so a response can also come back with no call, and your approval screen should appear only when a `tool_use` block is present. Because the type is `auto`, nothing is forced, which suits models like Claude Sonnet 5.6 that reject `any` and `tool`.